The chair of a community arts trust is asked by her board who is behind the grant-search tool she has proposed using with Claude. One member assumes it comes from a large overseas firm and wants to know what else the maker does.

The tool is Community Funding NZ, and its maker is All Too Human. In its listing in the Claude marketplace, All Too Human describes itself as "a small technology company in Motueka, Te Tauihu, that builds tools for iwi, community groups and local businesses." Iwi are Māori tribes. The chair can give the board three points from that self-description: the company is small, it is in Motueka, and it builds for three groups, one of which is community groups like her trust. She can add that the same company says it reviews the data on the more than 380 New Zealand funders in the plugin.